**API charges despite having a Claude subscription**

A person with a Pro, Max, Ultra, Team, or Enterprise plan might expect Claude Code to consume the usage included in that plan, yet see API usage charges instead. One cause is an API key present in the system's environment, which Claude Code uses for authentication in preference to the subscription. The environment variable responsible for this behavior is `ANTHROPIC_API_KEY`.